Much of a wedding planner's week goes to sending seating charts to venues and keeping up with the remarks that colleagues leave on drafts. He wants to know whether an AI agent connected to his company's files can deal with links and remarks as well as the files themselves. Those files are in Egnyte.

Six tools of the Egnyte MCP server handle links and comments. The server is listed in the Claude marketplace at claude.com/marketplace/plugins/egnyte, and a tool is a named operation that an AI agent can call. The names follow one pattern of create, get and list:

- Links: `create_link`, `get_link_details`, `list_links`
- Comments: `create_comment`, `get_comment`, `list_comments`

The link tools are the group relevant to his seating charts, and the comment tools are the group relevant to his colleagues' remarks. Together they make up six of the server's 24 tools.